A command-line tool for the review team is the next task for a developer at an e-commerce platform whose merchants use a Claude product-description writer. The tool should show flagged items and who sent each message. She is unsure whether to parse stored files or call a service.

Both work with Enterprise Frontier Safeguards (beta), where a flagged item is a Safety Case. In a Case bucket, the customer's own bucket where Anthropic writes readable Safety Cases and Transcripts, each Safety Case is a JSON file that the tool can parse.

The Safety Cases API, in beta and available on select platforms, takes two stages. The tool lists the Safety Cases first and then reads each message. The API returns a message's sender if Anthropic recorded one. A sender is therefore not guaranteed, and the tool should display something like "not recorded" rather than fail when it is missing.